**Catching late regressions after an agent reports success**

An agent that fixes code could over-fix or break something after its last test run and still end its turn. To expose that in Claude Managed Agents, a developer sends the same session one more request: run all the assertions again and display the finished file. The April 8, 2026 Claude Cookbook tutorial on fixing failing tests recommends this as its verify step, done in Python with a second `user.message` and the cookbook's `stream_until_end_turn` helper, which prints the turn's output.

```python
from utilities import stream_until_end_turn

check = "Re-run every assertion in test_calc.py, then cat /mnt/session/outputs/calc.py."
client.beta.sessions.events.send(
    session_id=session.id,
    events=[{"type": "user.message", "content": [{"type": "text", "text": check}]}],
)
stream_until_end_turn(client, session.id)
```